Two treasury colleagues compare notes about the TRES Finance plugin for Claude Code. One asks how feedback starts when she requests it herself; the other asks why a feedback question can come up after he merely types "looks good". Both cases belong to the plugin's `tres-request-skill-update` skill, which has two modes.

In explicit feedback mode, the user asks to submit feedback or report a bug, and the full guided flow starts at Step 1. In end-of-conversation mode, the user signals that the task is done with words like "thanks", "that's all" or "looks good". The skill then calls for a quick, non-intrusive nudge, described in its Step 0, and the full flow runs only if the user opts in.